**Can I pull a full week of asset prices from TRES Finance in one export? The API type is called `DAILY_ASSET_PRICING`, so I figured it gives one price per day over a range.**

It doesn't work that way. `DAILY_ASSET_PRICING` is the API type of the Asset Fiat Values report, in the Reference Reports category, and the report catalog of the tres-report-advisor skill (TRES Finance plugin for Claude Code) states that it covers a single 24-hour period with hourly granularity. Pricing across several days, such as your week, requires generating multiple exports. Each export has one tab, raw_data, with 9 columns: Asset Class, Asset Name, Asset Symbol, Asset Address, Platform, Price, Currency, Price Source and Datetime.